To launch an existing Claude Code routine on demand from another program and get back a session ID and a session URL, send an authenticated POST request to `https://api.anthropic.com/v1/claude_code/routines/{routine_id}/fire`. A routine is a prompt, repositories, and connectors saved together in Claude Code on the web, and this address is known as the routine fire endpoint. Integrations built on it should allow for change, because it is an experimental API in which token semantics, rate limits, and the shapes of requests and responses are not fixed.